To avoid hosting extra files, a backend developer pasted the full body of every company skill into one configuration response. Several skills have since grown large, and the response is slow to arrive.

That response comes from the bootstrap endpoint for Claude for M365, the Office add-ins his employer deploys through Google Cloud Vertex AI. An entry in its `skills` array can carry the skill inline as `content` or point to a file with `url`. Inline content travels within the bootstrap response, so it counts toward the bootstrap call's 10-second limit. Files at a `url` are downloaded after the bootstrap call, and only for skills the add-in keeps (the first 200 names).

Large skills belong behind a `url`:

```json
{
  "name": "contract-review",
  "description": "Reviews supplier contracts.",
  "url": "https://skills.example.com/contract-review.zip"
}
```

Each such download has its own 15-second limit.